Priya's company sells bookkeeping software, and she ships two things for Claude Code users: a plugin and a Model Context Protocol (MCP) server that connects Claude Code to the product. She has two sets of instructions to distribute. One explains invoice formatting and reads identically for every customer. The other describes approval steps that change with the customer's organization and role.

Both are skills, and they belong in different places. The invoice skill goes in the plugin, because a skill that is the same for every user fits there. People who only connect to her server won't get it unless they also have the plugin. The approval skill should be served from the MCP server, which is the right home when a skill's content depends on the user's account with the service, such as the account's organization, role, or settings.